**Maintainer's guide: which text to edit in a Claude API orchestration mode**

Three pieces of text shape an orchestration mode, the developer-built switch that lets a model delegate substantive tasks to parallel subagents. In Anthropic's Python example, which uses `claude-opus-5-6`, they are the top-level `system` field, the short mode reminders, and the description of the Workflow tool. Each kind of change has one proper home.

**To alter how the model orchestrates,** edit the Workflow description. It carries the real behavioral contract: the opt-in rule, the standing consent that applies while the mode is on, the guidance on how finely to split work, and the quality patterns. The reminders are brief on purpose; their job is to flip the mode and refer the model to that description.

**To switch the mode on or off,** send a reminder as a mid-conversation system message, that is, a system message placed partway through the conversation. Leave the top-level `system` field alone, because keeping it constant is what preserves the cached prefix. This approach is limited to models and platforms with support for mid-conversation system messages.

**To end the mode,** keep the tool in place. No second, more restricted tool needs to be swapped in. The example sends this exit notice one time:

```python
MODE_EXIT = (
    "Orchestration mode is off. The Workflow tool's standard opt-in rule applies again."
)
```

From that point the Workflow tool is back to per-request opt-in. Its description covers the case with the sentence "When a system message says the mode is off, revert to the opt-in rule above."